English is not the only language in which an application can use Claude. A recipe app with readers in several countries, for instance, can rely on Claude working in many languages, with performance that is strong when measured against English. Claude Platform counts this ability among its platform features and gives it the name multilingual support.